Tomasz runs a landscaping business, and his ideas for office work tend to arrive on Saturday afternoons when he is nowhere near his desk. His workaround is to text himself a reminder, which he usually finds days later.

Running Claude Cowork in the cloud fits this situation. With Cowork running in the cloud, a user can hand off a task from their phone, for example when something comes to mind off-hours. The next time Tomasz thinks of a piece of work over the weekend, he could delegate it to Claude from his phone and skip the text to himself.

Two conditions apply. Running Cowork in the cloud is in beta, and it is available only on eligible plans, so Tomasz needs to be on an eligible plan before he can use it.